Version 1.94.0 is the oldest VS Code release you can use if you want Claude in a chat panel beside your project files. Alongside that editor version, access has to come from somewhere. A subscriber can rely on a Claude plan, provided the plan includes Claude Code, while someone paying for API usage can use a Claude Console account. These are the requirements for running the Claude Code extension for VS Code.